**Q: The hosted MCP service I want in my Claude Code plugin signs users in with OAuth. My guess is that I don't write any auth settings and just give the URL. Am I missing something?**

Your guess is right for an SSE (Server-Sent Events) server that uses OAuth. The plugin-dev mcp-integration reference shows a Model Context Protocol (MCP) configuration with only `type` and `url`:

```json
{
  "hosted-service": {
    "type": "sse",
    "url": "https://mcp.example.com/sse"
  }
}
```

Claude Code handles the OAuth flow from there. It prompts the user to authenticate on first use, opens the browser for the flow, stores the tokens securely and refreshes them automatically. The reference also advises documenting the OAuth scopes required.